**`distinct_session_count` in `science_metrics`**

`distinct_session_count` is a field of the `science_metrics` object, which the Claude Enterprise Admin API (Enterprise plans only) returns as per-member Claude Science metrics from:

```
GET /v1/organizations/analytics/users
```

It gives the number of distinct Claude Science sessions. The value is null on aggregated rows where a distinct count can't be computed, so code that reads the field needs to handle a null.